`package_skill.py` is the script that the skill-creator skill, in the anthropics/claude-plugins-official repository, uses to package a skill into a `.skill` file. According to skill-creator, it works anywhere with Python and a filesystem. Packaging therefore works in Cowork, and it also works on Claude.ai, where Claude can run the script and the user can download the `.skill` file it produces.